An agent that ports an old accounting codebase to a new language works for hours across hundreds of files. Its author uses two habits: writing the first few words of Claude's reply to steer it, and setting a fixed token allowance for reasoning.

Claude Opus 4.6, launched on February 5, 2026 for complex agentic tasks and long-horizon work, suits the job, but both habits need attention.

Writing the start of the reply is called prefilling the assistant message. Claude Opus 4.6 does not support it, so that step has to go.

The fixed allowance is manual thinking, `type: "enabled"` with `budget_tokens`. Anthropic deprecated it for Opus 4.6 at launch and recommended adaptive thinking instead:

```
thinking: {type: "adaptive"}
```

The author replaces the manual thinking setting with this one and removes the prefilled assistant message.